Every time a guest replies to a hotel chain's booking assistant, the backend pays full price to resend the house policies and the whole chat so far. Prompt caching on the Claude API fits this pattern: later requests read the repeated beginning of the prompt from the cache. Set two cache breakpoints, the markers for how far the cached prefix extends. Put one on the system prompt and one on the latest message.

Anthropic measured that layout on September 8, 2026, on tau2-bench retail, 114 customer-conversation tasks, with Claude Sonnet 5 at default effort. The public harness as shipped sends the full conversation uncached each turn and cost $0.223 USD per task. With both breakpoints it cost $0.062 USD, 72% less. Those figures include the simulated user's tokens. The pass rate went from 79.2% to 76.0%, a change too small to measure at that sample size.